After reading a comparison, a buyer types "Pursue Example Finishing" and then worries that he has just committed the plant to that shop. He has not. The supplier-quote-request skill of Claude for Manufacturing holds that "The recommendation is not a decision", and it counts saying to pursue a supplier as a next step and not a selection. A selection is recorded only when the buyer says they are going with a bid, with their name. Until then, the skill tells Claude never to write "awarded", "selected", "chosen" or "placed" about a bid the buyer has not chosen, and never to draft an award notice before the buyer has chosen. When this buyer is ready to commit, he states it directly, for example "Go with Example Finishing at both breaks.", and gives his name.